**Change request: first Docker Compose deployment of a Claude Enterprise MCP tunnel**

**Summary.** We propose to run the MCP tunnel stack on one Linux host using Docker Compose, based on release 3.0.0.

**Why this release.** Anthropic first published its reference Docker Compose file in release 3.0.0 on December 15, 2026. The same release was also the first publication of Helm chart 3, the chart our Kubernetes colleagues use.

**Precondition: verification.** The release must be verified before deployment begins. We do not need to write a Compose-specific procedure, because the verification step is the same for Helm and for Docker Compose. The Kubernetes team's walkthrough of that step therefore applies to this host as well.

**Value for the reviewer to confirm.** A digest is the `sha256:` value published for each component of a release. The tunnel client image in 3.0.0 was `tunnel-client` `v0.4.9`, published with this digest:

```
sha256:c2c8d7e0b49f5cd892d76e9912d87a7c543d929425637d7d2fa7a57d1444f94b
```

Please compare it in full with the value in our plan.

**Certificate authority.** Our plan lets the stack's setup component create the certificate authority (CA). In release 3.0.0, a CA created that way used ECDSA P-384, so that is the algorithm we expect to record for this deployment.

**Order of work.**

1. Verify release 3.0.0.
2. Confirm the `tunnel-client` digest shown above.
3. Deploy on the Linux host with Docker Compose.
4. Test a tool call through the tunnel.